**Splitting pull request review rules across several files**

A team whose review instructions have become long, or that already keeps security rules in a separate file, doesn't have to paste everything into one place. Claude Code's Code Review can assemble its instructions from several files. In the `REVIEW.md` at the repository root, write a line with nothing on it but `@` and the file name:

```markdown
@review-security.md
```

The contents of `review-security.md` then replace that line and count as part of `REVIEW.md`, provided the review reads `REVIEW.md` from a protected branch.